`--kill-session-after-min`, the wall-clock session limit of the Claude Code self-hosted runner, acts differently by version. On v2.1.260 or later, the runner releases a session that reaches the limit so it can resume on its user's next message. It terminates the session only if the session is still on the runner when the `SELF_HOSTED_RUNNER_MAX_LIFETIME_GRACE_MS` grace window ends. Before v2.1.260, the runner terminated the session at the limit. Self-hosted environments are in public beta on Team and Enterprise plans.